**Verifying an impact report before sharing it with funders**

Verification is a required step for any impact report written with Claude: critical metrics should always be checked against the organization's source records before distribution. Claude excels at analyzing data and transforming it into compelling narratives, but that strength does not remove the need to cross-check key figures. If a report says a nonprofit served 347 students across three locations, someone should confirm those numbers in the enrollment records. Correct information helps preserve stakeholder trust.